Two skills, one for each of two products, make up the contents of a Claude marketplace plugin in the Code and Databases categories. Questions about the Handsontable DataGrid component go to the skill called `handsontable`, while work with the HyperFormula calculation engine goes to the skill called `hyperformula`. The plugin that bundles this pair is Handsontable Skills.